Suppose a platform sends several customers' Claude traffic using its own bucket and key. If either one fails, all customers whose traffic uses it are affected. If instead a bucket or key held by one customer fails, the effect is usually limited to that customer. This narrower reach is a property of a customer's own bucket and key in Enterprise Frontier Safeguards (EFS).